Set Up Slack Channel works like an update when the target channel is already set up in the Claude Tag API (beta, open to Claude Enterprise organizations only). The errors that it returns in that case are an update's errors. If the request is refused, the channel keeps the settings it had stored, with one caveat: the reply mode exception applies after a `409`.